**Q: Our MES export dwarfs our ERP item master. I assumed Claude for Manufacturing would convert part numbers to the MES format, since that's where most of the rows are. Is that how it works?**

It goes the other way. The join-keys reference in the plugin's `data-consolidate` skill says "Source of truth decides direction." When two sides disagree on the shape of a key, the skill tells Claude to normalize toward the system designated as that key's source of truth, not toward whichever side has more rows.

For part numbers, the ERP item master is that reference, and it stays so even when the MES (manufacturing execution system) export has ten times the volume. Row count plays no role in choosing the direction.